Twelve AI agent skills for cross-platform Meta advertising, including work on Facebook and Instagram placements, are packaged together as one plugin in the Claude marketplace. The developer behind the package is Automations.app, whose name also appears in the plugin's title. The plugin is called Meta Ads Skills - Automations.app.